**Can't I just write `skills=["*"]` to turn on every skill in the Claude Agent SDK? Or `docs:*` for a group?**

No, the `skills` list takes no wildcards. A bare `*` and a `:*` suffix like `docs:*` both cause `query()` to reject the list before the Claude Code process starts, in TypeScript Agent SDK 0.3.221 and later and Python Agent SDK 0.2.129 and later. Earlier versions didn't run the check.

To let Claude invoke every discovered skill, pass the string `"all"` as the option's value in place of a list. For a subset, spell out each skill's exact name:

```python
# Every discovered skill
options = ClaudeAgentOptions(skills="all")

# Only these two
options = ClaudeAgentOptions(skills=["pdf", "docx"])
```

TypeScript takes the same values, for example `skills: "all"`.